The `validate_notebook.py` script, used by the cookbook-audit skill in the anthropics/claude-cookbooks repository, generates a markdown version of the notebook under audit and writes it to the `tmp/` folder. Reviewing this file saves context compared with reading the raw .ipynb file. The markdown keeps the notebook's code cells and leaves out their outputs, which makes for a cleaner review. Because `tmp/` is gitignored, these review artifacts do not get committed.